**Q: Which new event types should my parser expect for scripts after I enable `async_tools`?**

None for scripts. In a Claude Managed Agents session with async tools (beta, select models), the agent calls its tools through short scripts that Anthropic's servers run, but no event shows a script or the output that it gives to the agent.

The tool calls themselves remain visible. A call that runs emits the same types of events as it would in any other session. What does change is the order: events from the agent's other work can come between a call and its result, so check that your parser copes with that.